**Upload, manage, transform, analyze: four actions on media assets**

Uploading, managing, transforming and analyzing media assets are the four activities that one Claude marketplace listing says its servers make possible for users. The servers use MCP, the Model Context Protocol, and they belong to the Cloudinary connector. This description is the listing's own claim, published at claude.com/marketplace/plugins/cloudinary-connector, where the connector can also be added to Claude.